While reading saved transcripts from a photo archive tool, a developer finds assistant turns with nothing in them. They appear after Claude has started a long tagging job, and the loop has stored them like any other reply.

With async tools on the Claude Messages API, a slow call is answered with `status: "running"`, and Claude can end its turn while it runs. The response that ends the turn can be empty, meaning that its `content` has no blocks. A loop that stores every response needs a check for this, and it should leave an empty response out of `messages`. In Python:

```python
if response.content:
    messages.append({"role": "assistant", "content": response.content})
```

The tagging call is still running, so the loop keeps waiting. Two results for one call need a response from Claude between them, and a response that was left out doesn't provide that separation.